An ad-impression counter got a pointless lock last week because the lead agent applied a helper's bug report word for word, and the report was mistaken. The developer wants reports treated as leads, not orders.

That is the intended division of labor in a Claude Managed Agents (beta) specialist team, where a lead agent delegates to subagents running in separate threads. The lead checks every reviewer finding against the actual code before acting on it, which it can do because all threads share one filesystem. It then applies the fix itself, has the test writer run the tests again, and keeps design decisions and the final summary. State this in the lead's `system` prompt when calling `client.beta.agents.create` in the Python SDK:

```python
system="Check each reviewer finding against the code before acting on it, fix, and have Test writer re-run. Keep design decisions and the final summary for yourself.",
```